**Commercial Customers collection: copyright reports and web crawling**

The Commercial Customers collection of the Anthropic Privacy Center (privacy.claude.com) covers the API, the Console, and the Team and Enterprise plans, and it includes an article on copyright and one on crawling. "I think a user is infringing my copyright. How do I report it?" explains how to make a report. "Does Anthropic crawl data from the web, and how can site owners block the crawler?" addresses web crawling and the way to block it.